Catching hours of service violations, safety events and vehicle faults early is the job of alerts that a fleet user can set up through Claude. Tasks that repeat, such as a pre-dispatch check or a safety review every Monday, can be scheduled as recurring work in the same setting. Both abilities are listed for the Samsara MCP plugin, which gives Claude a connection to the user's Samsara account.